**What happens to arguments when a skill has no placeholder**

Leaving `$ARGUMENTS` out of a Claude Code skill does not discard what the user typed after the skill's name. According to the skills reference in the claude-code-setup plugin (anthropics/claude-plugins-official), the passed arguments still reach the skill; they are appended to its content. This applies only when the skill's text contains no `$ARGUMENTS` placeholder, the token that otherwise holds all arguments as a string. The appended text takes the shape `ARGUMENTS: <value>`.